**Our config says `claude-haiku-4-5-20251001`, used by both SDK code and a cURL smoke test. What needs editing for the Google managed move?**

Start with the ID. When you migrate from Claude Models on Google Cloud (Anthropic managed) to Claude Models on Google Cloud (Google managed), models earlier than Claude 4.6 take `@` where the hyphen before the snapshot date was. Your Claude Haiku 4.5 value becomes `claude-haiku-4-5@20251001`.

Once the SDK client is replaced, the Messages API calls made with it stay as they are, apart from those model IDs and any features that the Google managed offering doesn't support. The cURL test takes more work: it needs a new URL, new headers, and a new body.